**`"amount": "500"` on a Managed Agents budget means five hundred dollars, right? And why is it in quotes?**

It means $5. In a Claude Managed Agents (beta) session budget, `max_list_cost.amount` counts US cents, so `"500"` is $5, `"125"` is $1.25 and `"50"` is 50 cents. Five hundred dollars would be `"50000"`.

The value must be a whole number greater than zero, written as a string with no leading zeros. Decimal forms such as `"25.00"` are rejected, so convert dollars to cents before you send the request. As for the quotes, the amount is a string rather than a number so that no float rounding is ever applied to it.

```python
budget={
    "type": "limit",
    "max_list_cost": {"amount": "500", "currency": "USD"},  # $5
}
```